`handleCRC` is the function in the Zoom plugin's webhook server example (anthropics/knowledge-work-plugins) that answers Zoom's CRC, or Challenge-Response Check. It reads `plainToken` from `req.body.payload`, hashes it with HMAC-SHA256 keyed by the webhook secret `WEBHOOK_SECRET_TOKEN`, and encodes the digest as hex to get `encryptedToken`. The reply has status 200 and a JSON body carrying both tokens.

```javascript
function handleCRC(req, res) {
  const { plainToken } = req.body.payload;

  const encryptedToken = crypto
    .createHmac('sha256', WEBHOOK_SECRET_TOKEN)
    .update(plainToken)
    .digest('hex');

  res.status(200).json({ plainToken, encryptedToken });
  console.log('CRC validation successful');
}
```